**Q: I assumed the `owner/repo` shorthand for Claude Code plugin marketplaces can't target a specific branch or tag. Do I need the full URL for that?**

No, the shorthand supports pinning. `claude plugin marketplace add` accepts three GitHub forms: `owner/repo`, `owner/repo#ref`, and `owner/repo@ref`. Each one creates a `github` source, and Claude Code clones the repository. When you include a `ref`, the clone is pinned to it.

```bash
claude plugin marketplace add your-org/your-marketplace
claude plugin marketplace add your-org/your-marketplace#ref
claude plugin marketplace add your-org/your-marketplace@ref
```

Replace `ref` with the one you want. Both halves of the shorthand, the owner and the repo, have to follow GitHub's naming rules.